Turning raw tool access into workflows that are reliable and optimized is the benefit Anthropic describes for developers of MCP integrations who add an extra layer to their work. That layer is a skill, a set of instructions packaged as a simple folder that teaches Claude how to handle a task or workflow. Anthropic makes this point in its "Complete Guide to Building Skills for Claude."